`local-agent-mode-sessions/`, in the application-data directory of Claude Desktop on third-party (3P), contains a `local_<uuid>.json` file for each task or Chat conversation that runs on the device, with a working directory beside it. A new session's working directory is named with the first eight characters of the UUID. The session in `local_9f8e7d6c-5b4a-4c3d-9e1f-0a1b2c3d4e5f.json`, for example, uses `9f8e7d6c/`. If that eight-character name is already in use, the directory is named `local_<uuid>/` instead.